A customer approving an app for Linked billing (beta, Claude API) may not find the organization they expected. The choices come solely from the Claude account that the browser is signed in to, so organizations tied to some other account do not appear. That is how Claude's approval page behaves, and the page is served from `auth.claude.com`.